`CanStartRawRecording()` is the check that guards raw recording in the Zoom Windows Meeting SDK. The Zoom plugin's guide in anthropics/knowledge-work-plugins notes that feature availability varies by SDK app type, that some features need specific permissions, and that recording requires a special SDK app type. Code first confirms the recording controller exists, then calls `StartRawRecording()` only on `SDKERR_SUCCESS`. Any other result means recording is unavailable, from a wrong app type or insufficient permissions.

```cpp
IMeetingRecordingController* recordingCtrl = meetingService->GetMeetingRecordingController();
if (recordingCtrl) {
    SDKError canRecord = recordingCtrl->CanStartRawRecording();
    if (canRecord == SDKERR_SUCCESS) {
        recordingCtrl->StartRawRecording();
    } else {
        // Not available (wrong app type, insufficient permissions)
    }
}
```